When an existing `ant` CLI profile (a named Claude Platform sign-in) has to work in a different workspace, two things must change: the workspace recorded in its config and the token it holds. Editing the config alone leaves the old token bound where it was. The config is updated by writing `workspace_id` with `ant profile set`, and the new workspace's token comes from running `ant auth login` again under that profile:

```bash
ant profile set workspace_id wrkspc_01... --profile work
ant auth login --profile work
```